**Q: I'm new to all this and just finished an HTML page. Is there a fast way to get a grade on how search-friendly it is with the SearchFit SEO plugin?**

Run the plugin's `/seo-check` slash command in Claude Code:

```
/seo-check
```

It gives a quick SEO (search engine optimization) evaluation of any HTML page, and the evaluation is scored. That command is the quick check in SearchFit SEO. The plugin also includes an autonomous agent called the SEO Auditor, which produces scored audit reports, and you can ask in plain words with a request such as "audit example.com for SEO issues".